Humor in an oncall handoff report is limited to a single dry aside, permitted at a point where the figures have already earned it. Anyone who needs the complete conditions finds them in step 4 of the `oncall-handoff` skill, since the brief version in that skill's report template defers to it. The skill and its template ship in the claude-tag-oncall plugin of anthropics/claude-tag-plugins.